The closing-checklist skill in Anthropic's corporate-legal plugin (claude-for-legal repository) sets research obligations before regulatory or approval items are filled in. It notes that antitrust, foreign-investment and sector-specific approvals, such as HSR-style filings, CFIUS and industry regulators, have jurisdiction-specific mechanics, thresholds and timing windows that change. Claude is told to extract each regulatory condition's name from the purchase agreement and then research the currently operative mechanics: who files, when, what triggers a second request and what the waiting period is. It must cite primary sources and verify currency. The skill adds: "Do not populate a timing assumption from memory."